At a retail company, the finance analysts want Claude Code's cost metrics in one system while the operations group wants the event logs in another. The administrator, Dana, has been asking developers to export a second address in their shells.

The supported route is the signal's own variable in managed settings. A per-signal variable applies to one type of OpenTelemetry data and takes the place of the generic endpoint for it:

```json
{
  "env": {
    "OTEL_EXPORTER_OTLP_ENDPOINT": "https://collector.example.com:4317",
    "OTEL_EXPORTER_OTLP_LOGS_ENDPOINT": "http://localhost:4318/v1/logs"
  }
}
```

Dana swaps in her real logs address. If she also places a per-signal credential there, such as `OTEL_EXPORTER_OTLP_LOGS_HEADERS`, Claude Code removes any developer-set endpoint for that signal. This removal belongs to the locking behavior of v2.1.217 or later, and sessions exporting to the Enterprise Admin Console's collector aren't covered by it.